**Order of `tool_result` blocks in a message with late results (Claude Messages API)**

`tool_result` blocks come before any text in a `user` message. The rule holds for every `user` message, including one with late results, which async tools send for calls first answered as `running`. Among themselves, the result blocks can be in any order.

```json
{
  "role": "user",
  "content": [
    { "type": "tool_result", "tool_use_id": "toolu_01", "content": "Job 12 has finished." },
    { "type": "tool_result", "tool_use_id": "toolu_02", "content": "A result arrived." },
    { "type": "text", "text": "Which tests failed?" }
  ]
}
```